**Troubleshooting a summary-indexed RAG pipeline on the Claude API (Python)**

These entries concern pipelines modeled on the Claude Cookbook's Summary Indexed Documents example, which summarizes documents, ranks the summaries against a query, and extracts clauses from the best match. The helper `get_text` returns a response's text.

**Extra text surrounds the summary.** Ask `claude-sonnet-5-5` to wrap its whole summary in `<summary></summary>` tags, and set `stop_sequences=["</summary>"]` in `client.messages.create` (the example uses `max_tokens=8192`). Cut away the opening tag and whatever precedes it:

```python
get_text(response).split("<summary>", 1)[-1].strip()
```

**A document scores 0.0.** The value has two possible origins. The ranking model, `claude-haiku-5-5`, may have rated the summary 0, or the reply may have contained no number, which triggers the fallback:

```python
match = re.search(r"\d+(?:\.\d+)?", get_text(response))
ranked_score = float(match.group()) if match else 0.0
```

Print the raw reply to tell the cases apart.

**A document is missing from the ranking.** Only the highest scores survive `np.argsort(ranked_scores)[::-1][:top_k]`, and `top_k` defaults to 3 in `rank_documents`.

**Clauses come back as one block.** `extract_relevant_clauses(doc_id, query)` sends the chosen document in full to `claude-sonnet-5-5` and asks for clauses in their original wording, separated by `---`, along with an answer. The split pattern matches only when `---` sits on its own line, so confirm that the prompt still requests that separator:

```python
clauses = re.split(r"\n\s*---\s*\n", get_text(response).strip())
return [clause.strip() for clause in clauses if clause.strip()]
```

**Evaluation results are hard to browse.** If summaries are evaluated with Promptfoo, the open source LLM evaluation toolkit, `npx promptfoo@latest view` displays results dynamically. Run an evaluation first, because the command needs existing results.